**Q: I plan to disable our Claude API telemetry destination during collector maintenance. The spans queue up and arrive once I re-enable it, right?**

No, they are not delivered afterward. A telemetry destination (a beta Claude API organization resource) has a `state` of `enabled` or `disabled`. While it is disabled, the API delivers nothing to it, and spans produced during that time aren't delivered later, so expect a gap in your traces.

A disabled state carries a read-only `reason` that shows who disabled it. In your case it is `caller`, which means an update set `state` to `disabled`:

```json
{"type": "disabled", "reason": {"type": "caller"}}
```

The other reasons, `sustained_failure`, `invalid_address` and `redirect`, mean that the API disabled the destination itself.